Undoing a plugin removal isn't always a matter of sending the old list again. Some plugins, once taken off, can't be returned by API, such as one limited to a group of members, and organizations with restricted changes might find that none can be returned. Any plugin that fails the conditions for adding plugins is also rejected. These limits apply to Claude Tag Bundles, which load plugins into Claude's Slack sessions, when they are edited through the Claude Tag API, a beta for Claude Enterprise organizations only.